Anything the interface refuses, a telecom developer assumes, she can do from code. Her ticket today asks for a different model on the company's default Slack settings for Claude. The claude.ai page refuses the edit, and her scripts have no way to make it.

Some changes that Claude Tag read-only mode refuses aren't available through the Claude Tag API (beta, Claude Enterprise organizations only), whether the mode is on or off. Examples include:

* making a refused setting change, such as `model`, on the Slack defaults (Claude Tag's **Slack** page in claude.ai)
* disconnecting a workspace or Grid
* attaching a Bundle to a group direct message

For any of these, an organization owner must turn read-only mode off first, and then the change can be made by hand. While the mode is off, people can replace any setting or Bundle attachment.